A university IT developer changed the default access for a whole collection of plugins, yet the syllabus-builder plugin didn't follow. The likely cause is that it holds a setting of its own.

In the Claude Enterprise Plugins API, a marketplace is a container of plugins, and installation settings determine who can use an organization-owned plugin. The organization-wide value resolves in order: the plugin's own organization-wide setting if it has one, otherwise its marketplace's default, otherwise `not_available` (hidden). The plugin reports the result in `organization_installation_preference`, with `organization_installation_preference_inherited: true` while the value comes from the marketplace default.

Setting the organization-wide value stops the inheritance. To return the syllabus plugin to the marketplace default, the developer removes its organization-wide setting with `DELETE /v1/organizations/plugins/{plugin_id}/installation_settings/{target}`.